**ap-processor and `cash-flow-snapshot` data**

The ap-processor skill in Anthropic's Small Business plugin gives Claude two instructions about cash when it proposes a payment run, depending on whether `cash-flow-snapshot` data is available. If the data is there, Claude is to show the balance that remains after the run and whether payroll still clears. If the data is missing, Claude is to say so plainly and avoid implying that the run is affordable.